# Design note: a diagnostics panel for an app built on `ClaudeSDKClient`

**Context.** Our chat application uses `ClaudeSDKClient` from the Python Agent SDK, which maintains one Claude Code session across many exchanges. Operators want a panel showing the health of that session, with a few controls for MCP (Model Context Protocol) servers.

**Data sources.** Three async methods on the client feed the panel:

```python
async def load_panel(client):
    info = await client.get_server_info()
    mcp = await client.get_mcp_status()
    usage = await client.get_context_usage()
    return info, mcp, usage
```

`get_server_info()` supplies the server's initialization info, including the available commands and output styles. Its return type is `dict[str, Any] | None`, so the panel must render sensibly when it gets `None`.

`get_mcp_status()` returns an `McpStatusResponse` covering every configured MCP server.

`get_context_usage()` returns a `ContextUsageResponse`, which breaks context window usage down by category, skill and tool. It includes the data that the `/context` command displays in an interactive session.

**Decision: refresh context usage on request.** Claude Code computes the usage breakdown by making several token-counting API requests, and those requests never show up in the message stream. Our message log would therefore not record them. The panel will fetch usage when an operator clicks Refresh and will not poll on a timer.

**Controls.** A Retry button calls `reconnect_mcp_server(server_name)`, which tries again to connect to a server that failed or was disconnected. An on/off switch calls `toggle_mcp_server(server_name, enabled)`, which enables or disables a server in the middle of the session.

**Decision: confirm before disabling.** Switching off a stdio, SSE or HTTP server removes that server's tools, and the choice is also saved for the project. The switch will show a confirmation that states both effects.